Claude Code mods, as the anthropics/claude-code-playground GitHub repository defines them, are plugins that include a hooks module. Such a plugin can do two things: it can change what Claude Code does, and it can draw its own user interface. The repository gives two examples of that interface, a pane with buttons and a line shown above the prompt. Its examples of mods are kept in the `claude-code/mods/` folder.